**The two member endpoints used in a Claude Enterprise group audit**

```
GET /v1/organizations/rbac_groups/{rbac_group_id}/members
DELETE /v1/organizations/rbac_groups/{rbac_group_id}/members/{user_id}
```

The first Admin API endpoint lists who is in a group. An auditor pages through it for each group with sensitive roles and matches the emails against the identity provider's roster. The second takes out a member who no longer belongs. The `GET` needs the `read:rbac_groups` scope and the `DELETE` needs `write:rbac_groups`. Groups of type `scim`, which the identity provider provisions, are corrected in the identity provider rather than with the `DELETE`.